**The Seats and Billing pages in the Claude for Government tenant admin portal**

Seats and Billing both work with billing accounts, which fund organizations in Claude for Government. The Seats page hands out the seats in each billing account's pool to the organizations that account pays for. The Billing page displays every billing account's balance and sets spend caps, limits on how much each organization can draw from the account. Billing shows in the navigation only when it is available to the tenant.